**Two defenses against instructions planted in webpages**

Anthropic counters malicious page instructions in two ways. First, models that support browsing, `claude-sonnet-5-5` included, are trained to resist them. Second, browser output like screenshots and page text is scanned automatically, and a suspected injection causes the model to be nudged into verifying, before it acts, that the developer was the true origin of the instruction. That scanning is done by classifiers, which run when a Claude API application uses the browser use tool.